**The `initialize` control request and SDK MCP server connection timing**

In the Claude Agent SDK, the `initialize` control request can register an SDK MCP server. That is a Model Context Protocol (MCP) server whose custom tools are defined in your application code rather than in a separate process. For a server registered this way, the connection begins as soon as Claude Code processes the `initialize` request. Processing the request is what triggers the start of the connection.